`MISMATCH` arrives with two pieces of detail in the output of `prefix_diff.py`, the Python script that diffs consecutive Claude API requests for preserved thinking on models such as Claude Sonnet 5.5 or later. One is a verdict in the API's vocabulary:

```text
kind=system_changed; pattern=system_rerendered; sections=system; changed_validated=system.0
```

The other is an attribution line naming the site of the edit and the first changed character. The `pattern` value is the script's guess; where the API's own header says something different, the header is the authority.